When code moves to a new language, any test that imports an internal function disappears along with the old language and has no view of the port. Such a test can't decide parity. What can decide it is a check made from outside, where old and new implementations answer through one shared interface: a CLI, HTTP, file I/O or an exported API. The Claude Code Migration Kit makes this a rule for its judge harness in `prompts/00b-judge-setup.md`, which never permits testing through source-language internals.